**If I never fill in `scope`, which permissions does the local Microsoft 365 connector for Claude Desktop ask for?**

It asks for the standard read set. When the connector's `managedMcpServers` entry has no `scope` field, the connector requests these ten scopes at sign-in:

- `User.Read`
- `Mail.Read`
- `Mail.Read.Shared`
- `Calendars.Read`
- `Calendars.Read.Shared`
- `Files.Read.All`
- `Sites.Read.All`
- `Chat.Read`
- `OnlineMeetings.Read`
- `offline_access`

Nine of them grant read access to Microsoft 365 data, and `offline_access` refreshes tokens without prompting the user again. No write scope is in the set. Optional read scopes such as `ChannelMessage.Read.All`, `People.Read`, and `Notes.Read` are also outside it, so you have to list them in `scope` yourself if you want them.